A finance lecturer is preparing a class on government bond futures and wants to show students, in order, how a full comparison of a future with its deliverable bond gets assembled by an AI workflow.

The `/analyze-bond-basis` command from the partner-built LSEG Financial Analytics Plugin, in Anthropic's anthropics/financial-services repository, lays out seven steps:

1. Gather input: the bond future's RIC (its identifier) and an optional market data date.
2. Price the bond future.
3. Price the cheapest-to-deliver (CTD) bond.
4. Compute the implied repo rate.
5. Track the historical basis.
6. Add sovereign credit context.
7. Synthesize the report.

The order has a visible dependency: step 3 prices the CTD identifier that step 2 returns. The final step brings the results together in tables and a trade recommendation of long basis, short basis or neutral.